**Q: What does Claude for M365 actually write its data into, and where on the machine is it?**

Claude for M365 uses two forms of browser storage: IndexedDB databases and local storage. Both belong to the webview, or embedded browser, that Office provides, and all of it sits inside the signed-in user's operating system profile. The stores include `claude-chat-history` for conversation transcripts, `claude-local-skills` for skills the user uploaded, and `claude-mcp-gateways` for the client registrations and tokens of connectors the user has authorized.

Because everything is inside the operating system profile, wiping that profile destroys the data. Anthropic does not back it up, so export it before a wipe, rebuild, or reimage.